**Questions from a Team or Enterprise rollout of Claude's Gmail connector**

*Is Gmail included in our plan?*
Yes. The Gmail connector, which lets Claude search and act on your Google email, is offered on Free, Pro, Max, Ultra, Team, and Enterprise.

*Then why is Gmail missing from my connector list?*
On Team and Enterprise plans, it stays absent until an Owner or Primary Owner enables it for your organization.

*Once it is enabled, what does each member do?*
Open the Connectors directory at claude.ai/customize/connectors and select **Gmail**. On its page, select **Connect**, **Connect to Claude**, or **Add**, depending on which one is displayed. Then sign in to Google and grant the requested permissions. You can confirm that it worked at claude.ai/customize/connectors/yours, where Gmail is listed without a **Connect** button.

*Our organization uses Outlook. Does this connector apply?*
Use Claude's Microsoft 365 connector instead of the Gmail connector.

*Why won't Claude summarize the PDF attached to an email?*
Reading attachments requires a chat in which code execution and file creation is on, and each attachment can be up to 12 MB. Your organization's settings can also prevent it.

*I set a Gmail tool to Always allow. Why does Claude still ask?*
**Always allow** is a tool permission that lets Claude use a tool without asking, and **Auto** is a permission mode in which Claude can act without asking. On Team and Enterprise plans, Claude can still ask before making a change under either one. An Owner or Primary Owner can also limit which approval choices are open to you.